The Backstory plugin for Claude lets users put questions to Claude about their deals and accounts. Its Claude marketplace listing names three subjects to ask about: pipeline risk, stakeholder engagement, and next steps. Backstory connects Claude to the team's deal and account history, which the listing says spans every email, meeting, call, and CRM record.